An interior-design app works well on the Claude API. It uploads each client's style guide once and refers to it later, passes room photos as web links, and connects Claude to a remote paint-catalog server. The company is consolidating on AWS, and the developer has budgeted one afternoon for changing the client and the model ID.

That estimate is too small. Claude in Amazon Bedrock keeps the same Messages API shape, but its `bedrock-mantle` endpoint doesn't support three things that this app uses:

- The Files API, which handles the stored style guides.
- URL sources for images and documents, which handle the photo links.
- The MCP connector, which reaches the catalog server.

Agent Skills are unsupported too, so any Skill in the project is affected. Each of these code paths needs redesigning before the move. Tool use, prompt caching, citations and structured outputs remain available on `bedrock-mantle`.